A wedding-planning assistant's lead developer wonders whether a broken fetch buys extra time. Her script has failed to retrieve a flagged conversation since the day the matter was opened, and she assumes the deadline waits until she can see the text.

It doesn't wait. On Claude Platform, a Safety Case has a 7-day response window, and failing to read a flagged message through the Safety Cases API leaves that window unchanged. She should stop relying on the failing request and investigate another way. If the workspace has a Case bucket, she looks there for the message's Transcript, whose location the Safety Case file gives in `transcripts[].object_key`. If no Transcript exists, she works from her own logs. Whichever of the two she uses, her response to the Safety Case is due within its 7 days.